**Getting shorter visible answers from Claude without lowering the token cap**

If responses from the Claude API run longer than you want, lowering `max_tokens` is the wrong fix, because the model never sees that value and a response that hits it is cut off mid-thought. Leave the cap generous and specify the exact output shape in the prompt, followed by an example. In Anthropic's Python SDK, with `MODEL` as a model name, `system_prompt` as your system text and `claim` as a record:

```python
r = client.messages.create(
    model=MODEL,
    max_tokens=4096,
    system=system_prompt,
    messages=[
        {
            "role": "user",
            "content": (
                f"Claim {claim['id']}: {claim['summary']}\n\n"
                "Respond with exactly one line and nothing else:\n"
                "DECISION: <APPROVE|DENY|SUPERVISOR|FRAUD> | AMOUNT: $<n> | REASON: <≤20 words>\n"
                "Example — DECISION: APPROVE | AMOUNT: $3700 | REASON: covered collision, "
                "clean history, within authority."
            ),
        }
    ],
)
```